Before a budget meeting, a controller at a manufacturing company needs two things: whether people keep using Claude, and what the month will cost. Analytics chat, where Claude answers plain-language usage questions for Enterprise plan organizations, covers both areas. He needs the usual analytics dashboard permissions. For active users and adoption, he can ask:

- "Show me daily, weekly, and monthly active users"
- "How did our key metrics change week over week?"
- "Is our stickiness going up or down?"

For spend, he can ask:

- "Show me daily spend for the last 30 days"
- "Break down spend by model"
- "Compare spend on Claude vs Claude Code"
- "What's our cost per active user?"
- "What will we spend this month at the current rate?"

Results cover the last 30 days unless he names another range.